Minutes before the lunch rush, a restaurant group's developer finishes repairing the server that approves managers' prompts to Claude. It had been answering with malformed responses until Claude's calls dried up, and she wants screening back now.

Her organization uses Inference hooks, a Claude Enterprise feature that holds requests for an allow or deny verdict from an AI security server. Sustained failures attributable to that server trip a circuit breaker, and the server is no longer contacted. Manual recovery has two steps, in this order: fix the server, then turn **Enforce verdicts** back on from the Inference hooks settings page, which resets the breaker.

That page is reached in claude.ai through **Organization settings**, then **Data and privacy**. Configuring Inference hooks requires the `organization:manage` permission, held only by the **Owner** and **Primary owner** roles, so an **Admin** has to ask one of them.